Renewals for an auto-repair estimate tool come back with `invalid_client`, and the developer is unsure how the app is meant to prove its identity when it renews a garage's tokens.

In Linked billing (Claude Platform OAuth, in beta), `invalid_client` means that the client assertion failed. That assertion is a JWT from your identity provider for your app's **Expected audience**. Anthropic's Python refresh sample authenticates to `auth.claude.com` inside the JSON body, using three fields: `client_id` (a `clid_` ID), `client_assertion_type`, and `client_assertion`. The remaining two fields describe the refresh itself.

```python
import os
from pathlib import Path

request = {
    "grant_type": "refresh_token",
    "refresh_token": tokens.refresh_token,  # the garage's current one
    "client_id": "clid_01ABcDeFgHiJkLmNoPqRsTuV",
    "client_assertion_type": "urn:ietf:params:oauth:client-assertion-type:jwt-bearer",
    "client_assertion": Path(os.environ["CLIENT_ASSERTION_FILE"]).read_text().strip(),
}
```

The sample reads the JWT from the file that `CLIENT_ASSERTION_FILE` names. An `invalid_client` refusal revokes nothing, so the developer can fix the assertion and send the refresh again.